**One argument against a tier leaves it in the search**

A Claude tier whose low-effort cost projects above the next lower tier's medium-effort cost has not yet lost its place in a cost-search grid. The result has to hold for every projection across the documented error band. There must also be no evidence, measured or reported, that the tier spends few enough tokens on this kind of workload to make up the difference. Only when both findings agree does the cost-plausibility screen treat the case as overdetermined and move the tier to the above-grid extension.